**Our marketing team keeps waiting on launches. How does Webflow say it speeds up getting website experiences live with Claude?**

Webflow's Claude Marketplace listing credits two things used together. One is Webflow's flexible visual development tools, which teams use to build, manage, and optimize web experiences. The other is Webflow's MCP server, the connection through which Claude can work directly in a Webflow site. The listing's claim is that pairing the visual tools with that server lets teams launch website experiences faster.